Several analysts at a research institute say their Claude Code cloud sessions never get a machine. Deepa, who administers the setup, wants an urgent notice when sessions are stuck this way and a clear next step.

In a Claude Code self-hosted environment, in public beta on Team and Enterprise plans, the optional orchestrator starts runners as sessions queue. The sample Prometheus alert `ClaudeOrchestratorCircuitBroken` fires at critical severity when sessions are blocked from spawning for 1 minute.

```yaml
- alert: ClaudeOrchestratorCircuitBroken
  expr: max by (namespace) (claude_code_self_hosted_orchestrator_queue_circuit_broken_sessions and on (instance) max_over_time(claude_code_self_hosted_orchestrator_connected[2m]) == 1) > 0
  for: 1m
  labels: {severity: critical}
  annotations:
    summary: "Sessions blocked from spawning: {{ $value }}. Read each one's error in the Activity tab, fix the cause, then select Retry"
```

The remedy is to read each session's error in the environment's **Activity** tab, fix the cause, then select Retry. A session stays blocked until an Owner retries it or a user sends it a new message, so the count can stay above zero after the fix.